Hye-jin's support bot was offline over a weekend, and hundreds of customer emails piled up. She would rather receive them in manageable chunks than in one huge reply from the MCP server.

The optional `maxEvents` parameter of `events/poll` does this. It belongs to the MCP Events extension defined in SEP-3415 (Final, created 2026-10-05) and caps the number of events in a response:

```json
{
  "name": "email.received",
  "arguments": {"from": "*@anthropic.com"},
  "cursor": "historyId_99840",
  "maxEvents": 50
}
```

When more events are available than the cap allows, the server returns a partial batch, an intermediate cursor and `hasMore: true`. Her client passes that intermediate cursor in the following poll to fetch the next chunk. Leaving `maxEvents` out does not remove batching from the picture: the server then applies its own default.